**Agents are archived, not deleted, in the Go SDK (beta)**

A developer looking for a way to delete an agent in Anthropic's Go SDK will find no `Delete` on the beta agents service, `client.Beta.Agents`. What the service provides is archiving, a POST to /v1/agents/{agent_id}/archive. The response uses the ordinary agent type, `*anthropic.BetaManagedAgentsAgent`, the same type that `New`, `Get` and `Update` return. The method for this is `client.Beta.Agents.Archive`.

```go
client.Beta.Agents.Archive(ctx context.Context, agentID string, body anthropic.BetaAgentArchiveParams) (*anthropic.BetaManagedAgentsAgent, error)
```